Someone setting up Anthropic's employment-legal plugin who has no regular attorney is shown where to find one. Individuals are pointed to legal aid organizations, and small businesses to local law school clinics or equivalents such as SCORE mentors in the US. The quickest route named is the professional regulator's referral service, which most regulators offer: a US state bar; the SRA/Bar Standards Board for England & Wales; the Law Society for Scotland, Northern Ireland, Ireland, Canada or Australia; or a local equivalent. Claude adds this guidance under the cold-start-interview skill in the claude-for-legal repository.